Contacting the organization's Anthropic account representative, or Anthropic support, is the expected step when a verifier finds that a signed commitment from the beta Access Transparency log does not pass signature checking. The rule applies to every signing key the log uses. Such an outcome counts as a verification failure, and the condition that triggers it is a checkpoint failing the signature check.